Repeat compaction uses the same request as the first round. With on-demand compaction in the Claude API (beta `compact-2026-09-04`), a history that opens with a `compaction` block can be sent with the `compaction` parameter once more. The fresh block covers the earlier summary along with all messages after it, and later requests carry only that newest block. In Python, where `client` is an `anthropic.Anthropic()` instance and `history` begins with an older block (add the conversation's system prompt and tools if it has them):

```python
summary = client.beta.messages.create(
    model="claude-opus-5-6",
    max_tokens=16000,
    betas=["compact-2026-09-04"],
    messages=history,
    compaction={"type": "summarize"},
)
if summary.stop_reason == "compaction":
    history = [{"role": "assistant", "content": summary.content}]
```